**RFC 8414 and OpenID Connect metadata URLs for an issuer with a path**

RFC 8414 and OpenID Connect place an authorization server's metadata at different URLs when the issuer contains a path. For the issuer `https://auth.example.com/tenant1`, RFC 8414 puts the well-known segment before the path, while OpenID Connect usually appends its segment after it:

```text
RFC 8414:        https://auth.example.com/.well-known/oauth-authorization-server/tenant1
OpenID Connect:  https://auth.example.com/tenant1/.well-known/openid-configuration
```

The Model Context Protocol (MCP) authorization example servers for protocol version 2026-07-28 need one of these as their metadata URL setting, which is `METADATA_URL` in TypeScript and Python and `metadataUrl` in C#.